**Briefing: Meta reporting and account operations in Lena**

*What it is.* Lena is Extuitive's plugin in the Claude marketplace for marketers running paid social on Facebook and Instagram. This briefing covers its reporting and day-to-day account functions, as its listing presents them.

*Metrics.* Lena reads figures live from Meta Insights: spend, ROAS (return on ad spend), CPA (cost per acquisition), CTR (click-through rate), conversions and purchase value.

*Levels and breakdowns.* Those figures are available at four levels: account, campaign, ad set or ad. They can be split by age, gender, country, placement, device, hour or dynamic creative asset.

*Operations.* Beyond reading numbers, Lena lists and updates campaigns, ad sets and ads. It also manages audiences and checks ad identities and account setup, and the listing says none of this requires opening Ads Manager.

*Reading and acting together.* One suggested prompt combines a metric with a change: "Pause the ad sets with CPA above $40." Another asks only for a report: "Which ads spent the most this week and what was their ROAS?" A third suggestion, "Build a prospecting campaign with these three creatives," belongs to the launch side of the plugin.

*Tools.* Listed tools for fetching and listing include `get_meta_insights`, `get_meta_actions`, `get_meta_ad_config`, `get_meta_ad_identities`, `get_meta_audience`, `list_meta_audiences`, `list_meta_objects`, `list_ad_accounts` and `list_organization_members`. The listing also shows `describe_creative`, `get_brand_research` and `contact_support`.